**The life of a project in Claude Desktop v20.12914.0**

This walkthrough follows one project on a user's computer in a third-party (3P) deployment, using the changes released on 2026-12-31 in Claude Desktop v20.12914.0. Two stages depend on the administrator setting `projectCoordinatorEnabled`, in opposite ways.

**Adding material.** Users gained a way to add files from a GitHub repository to a project on their computer. It had two conditions: the organization provided the built-in GitHub connector, and `projectCoordinatorEnabled` was off. Sync got the newest version.

**Choosing a model.** A model picked in the message box on the project's page was remembered for new work in that project. Other chats kept their own model. Effort and Thinking were kept for each model, so each model had its own values.

**Measuring cost.** Administrators could attribute cost to the project through OpenTelemetry. The data of its chats, tasks, and Code sessions carried `claude.project.id`. Some of the data also had `claude.project.name`, and for chats and tasks in `managedProjects` that name was always present.

**Archiving.** This change applied where `projectCoordinatorEnabled` was on. Archiving a project stopped its running work. The project's chats and tasks stayed readable, and this was also true for projects archived earlier. To go on with any of them, the user had to unarchive the project first.

| Stage | Required state of `projectCoordinatorEnabled` |
|---|---|
| Add files from a GitHub repository | Off |
| Archiving stops running work | On |